**Removing a single memory: is it the delete permission?**

*On Claude Models on Google Cloud (Anthropic managed), I want to drop one memory from a memory store. That needs `memoryStores.delete`, correct?*

No, it needs `memoryStores.update`. The `memoryStores.delete` permission applies only to removing the entire store through `DELETE /v1/memory_stores/{memory_store_id}`. Updating the store, and creating, changing or deleting an individual memory in it, all fall under `memoryStores.update`:

```
POST   /v1/memory_stores/{memory_store_id}
POST   /v1/memory_stores/{memory_store_id}/memories
POST   /v1/memory_stores/{memory_store_id}/memories/{memory_id}
DELETE /v1/memory_stores/{memory_store_id}/memories/{memory_id}
```

The last route uses the HTTP `DELETE` method, but Google Cloud IAM still checks it against the update permission. The predefined roles `roles/claude.user` and `roles/claude.admin` both include `memoryStores.update`, and `roles/claude.viewer` lacks it.